**Q: I assumed the helpers in the Zoom Video SDK Flutter wrapper only handle audio and video, and that things like chat or transcription sit somewhere else. Is that right?**

No, the helpers reach further than audio and video. The video-sdk skill of the partner-built Zoom plugin, in Anthropic's knowledge-work-plugins repository, lists eight areas under the wrapper's domain helpers: audio, video, chat, share, recording, live transcription, phone and subsession. Chat and live transcription are therefore in the same layer as audio and video. Domain helpers are one of four layers that the skill names for the Flutter wrapper. The other three are the core platform wrapper (`ZoomVideoSdk` and the platform channel), the session object with its user and session state models, and the event channel.